A developer who runs a recipe-planning service wants people who add its connector in Claude to create an account on the spot. Before asking Anthropic to review the connector, she wants to know what could derail the request.

The feature she needs is sign-up from your connector, part of the Signing in with Claude beta. It shows a dialog box in Claude that offers **Continue with Claude**, and it stays off for a listing until she asks Anthropic to turn it on.

Two things stop or cancel a connector review request. First, a change to the OAuth app that starts an app review cancels an open request. Second, a data setting on the Claude Console organization, such as zero data retention, HIPAA readiness, or a customer-managed encryption key, prevents submission in the Console. She should check her organization's settings and hold off on app changes while the request is open.